**My approval handler for Claude Managed Agents has a field called `tool_use_id` to fill in. Where does that value come from?**

Take it from the event that announced the call. When a tool call is held for approval, either because its permission policy is `always_ask` or because the server paused it under `auto`, you reply with a `user.tool_confirmation` event. Its `tool_use_id` is the event ID of the triggering tool-use event, and that ID begins with `sevt_`. The field name tempts people to supply a `toolu_` ID, which is the wrong value here.

```json
{ "type": "user.tool_confirmation", "tool_use_id": "sevt_abc123", "result": "allow" }
```

If your handler is about to send something that starts with `toolu_`, it read the wrong identifier.